**"Set benchmarks for the progress that matters to you"**

"Set benchmarks for the progress that matters to you" is the final section of AI Fluency for Scientists (beta) on Claude Academy. It notes that new models come out often and that their public scores say little about a scientist's own work. The section gives learners a repeatable way to measure whether AI is getting better at the tasks they care about, and has them decide in advance what they will do when it is.